**How to build a target shortlist with the deal-sourcing skill**

Discover Companies is the first step of the `deal-sourcing` skill, part of the private-equity plugin in Anthropic's anthropics/financial-services repository. It turns a private equity investor's criteria into a shortlist of possible targets.

**1. State the sector.** The skill tells Claude to ask what space you are looking in. Its own sample answers are "B2B SaaS in healthcare" and "industrial services in the Southeast".

**2. Give the deal parameters.** There are five:
- revenue range
- EBITDA range (earnings before interest, taxes, depreciation and amortization)
- growth profile
- geography
- ownership type, which may be founder-owned, PE-backed or corporate carve-out

**3. Let the search run.** Claude is directed to use web search to find companies that match, and to look at four kinds of material: industry reports, conference attendee lists, trade publications and competitor landscapes.

**4. Read the shortlist.** Each entry is supposed to carry seven items: the company's name, a description, its estimated revenue or size, its location, the name of the founder or CEO, its website, and an explanation of why it fits the investment thesis. The revenue or size figure is an estimate.

**5. Expect a short list.** The skill puts quality ahead of quantity and states the rule this way: "5 well-researched targets beat 20 generic ones". In the skill's example interaction, the shortlist holds 5-8 companies with key details.